**Data-changing MCP tools and their extra risk**

A data-changing MCP tool is one that adds, edits or deletes something through the API behind the server, and it carries more risk than a tool that only reads. Take `book_room` in a fictional room booking server. The booking API can save the booking and then time out before it replies. With no reply, the tool treats the call as failed even though the room is booked. Should Claude try again at that point, the person ends up holding two bookings.